Before nf-core pipeline execution can begin at Step 1 of the main workflow, downloaded data has to be described in a samplesheet. Building it means matching each SRR accession to its files, pairing R1/R2 reads and assigning conditions. The FASTQ files themselves arrive through parallel transfers that resume automatically. These two stages close out the GEO/SRA acquisition workflow in the nextflow-development skill of Anthropic's bio-research plugin.